A math tutoring service on Claude Opus 4.5 keeps a hand-tuned table of how many tokens of reasoning to allow for each problem type. That table exists because Claude Opus 4.5 uses extended thinking, the manual mode of earlier models in which the developer sets `budget_tokens`.

The current lineup works differently. With adaptive thinking, the model decides how much to think, steered by the effort parameter. Adaptive thinking is always on for Claude Fable 5.2, Claude Opus 5.6 and Claude Sonnet 5.6. Claude Haiku 5.5 is listed as adaptive too, without the always-on label.

For as long as the tutor runs on the deprecated Claude Opus 4.5, `budget_tokens` is how its thinking is set. After a move to the recommended replacement, Claude Opus 5.6, the developer steers thinking with effort, which defaults to `medium` there.